`api.md`, shipped inside the `anthropic` crate's source, lists every method of Anthropic's beta Rust SDK for the Claude API. After the crate is installed, that source sits under `~/.cargo/registry/src/` on your machine. The `examples/` directory in the same place holds complete programs. Use the first to check whether a method exists and the second to see working code from start to finish.